**Our team works in Claude Console and has an organization there. I assumed anything under `/v1/organizations` was available to us, including deleting connector request blocks. Correct?**

Not for this endpoint. Delete Connector Request Block (`DELETE /v1/organizations/connector_request_blocks/{directory_connector_id}`), which lets members ask again for a connector that the organization had blocked, is part of the Connectors API. That API is in beta and is offered to Claude Enterprise organizations only. Claude Platform organizations, the ones that use Claude Console, cannot use it. There is a second exclusion as well: organizations with HIPAA readiness enabled don't have access to the Connectors API. An eligible Claude Enterprise organization calls it with the `anthropic-beta: ce-connectors-2026-09-16` header.